Anyone weighing a new cookbook idea should check it against four patterns that are generally declined: porting an external framework or project into the SDK, writing a notebook whose main purpose is promoting an outside tool or service, repeating what official documentation already covers, and proposing something with no concrete implementation plan. The Claude Cookbooks Issue & Contribution Guidelines list these under the heading "We generally don't accept".